`mcp-read-only-tool-review` is a review skill in MCP Connections - Automations.app, the plugin that Automations.app offers in the Claude marketplace. It examines MCP tools on four points: actual read-only behavior, downstream effects, sensitive results and account isolation. The review takes place before narrowly scoped access to the tools is approved.